**My Claude chat in VS Code is a wall of tool output, and my quick tangents make it worse. Any way to tidy up?**

Two features of the Claude Code VS Code extension address those problems.

For tangents, type `/btw` followed by your question in the prompt box. That asks a side question without adding to the conversation:

```text
/btw what does this error code mean?
```

For the tool output, type `/` in the prompt box and select **Focus view**. It collapses tool calls, their results, and thinking into expandable rows, so you can open a row when you want to see its detail.